**The `output.html` report**

`output.html` is the report file generated when you run an evaluation with `PromptEvaluator`, the Python class that wraps the evaluation pipeline in Claude Academy's "Claude with Amazon Bedrock" course. You open it in a browser. For every test case, it shows detailed results: the score, the reasoning, and the actual output that your prompt generated.